**What justifies departing from a stronger model's plan**

Trying a recommended step and watching it fail is a valid reason for an executor model on the Claude Messages API to adjust course. Finding that the actual file, or the paper itself, states something contrary to a particular claim is another. Seeing its own test succeed is not proof that the recommendation was mistaken, because that test likely examines something else. Otherwise the guidance carries serious weight. Anthropic's suggested advice-handling block for the beta advisor tool (`advisor_20260301`) sets out this standard.